**Q: Can I buy prepaid credits for Claude Platform on AWS or Claude in Microsoft Foundry? And how often do I get billed?**

Prepaid credits aren't offered on either one. Both platforms are postpaid only, so you pay in arrears for usage that has already happened.

Metering and invoicing run on different schedules. Anthropic converts your token usage into Claude Consumption Units (CCUs), the $0.01 USD unit used for marketplace invoicing, and reports the quantity every hour. Claude Platform on AWS reports to AWS Marketplace, and Claude in Microsoft Foundry reports to the Azure Marketplace. Invoices are then issued monthly.